**Why does my sliding window of screenshots wreck prompt caching?**

*My computer use loop drops the oldest screenshot each turn to keep the count steady. It seemed tidy, but caching stopped helping.*

Dropping one screenshot per turn invalidates the prompt cache on every turn. Prune in batches instead: let screenshots accumulate, then remove several at once. A reasonable starting point is to prune every 25 turns and keep the last three screenshots.

Two conditions apply on the Claude API. If your screenshots exceed the stricter width and height limit for requests with more than 20 images, prune often enough to stay at 20 or fewer. On models with preserved thinking, pruning invalidates later thinking, so on-demand compaction (in beta) is the preferred approach there.